**Where `ZOOM_SDK_KEY` and `ZOOM_SDK_SECRET` are found**

`ZOOM_SDK_KEY` (SDK identity) and `ZOOM_SDK_SECRET` (SDK auth signing) come from the same place, according to the Cobrowse SDK environment variables reference in the Zoom plugin for Claude. That reference gives an identical path for both required keys: "Zoom Marketplace -> Cobrowse/Contact Center SDK app -> App Credentials". A developer opens the Zoom Marketplace, goes to the Cobrowse/Contact Center SDK app, and reads the two values under App Credentials. The plugin is published in the `anthropics/knowledge-work-plugins` repository.